An operator of a fleet tracking product wants to test her MCP gateway's token handling, so she points the test command at the server's settings file. Its key path, `/run/cma-server/agent-identity/signing-key.pem`, doesn't exist on her machine.

In self-hosted Claude Managed Agents, `cma-server check-gateway` sends a gateway valid and invalid agent identity tokens (signed JWTs naming an agent), and it takes a settings file of its own, such as `check-gateway.yaml`. Copy in only the server's `mcp` and `agent_identity` sections, and add `limits.mcp_call_timeout` if the server sets it.

Then, in the copy's `agent_identity` section, set `key_file` to where the key sits on the machine running the command:

```yaml
key_file: ./agent-identity/signing-key.pem
```

If the key's directory was moved into `compose`, the path is `./compose/agent-identity/signing-key.pem`. Pass the file with `-config check-gateway.yaml`.